**Q: Writing the on-call runbook for our Claude API integration. What exact text signals that we've run out of credits, and what should the responder do?**

Once the organization's credit balance is exhausted, Claude API requests return this message:

```text
Your credit balance is too low to access the Anthropic API. Please go to Plans & Billing to upgrade or purchase credits.
```

It points to a funding problem. For the response step, have someone purchase credits or turn on auto-reload on the Billing page of the Claude Console, `platform.claude.com/spending/billing`. If the organization relies only on the monthly API credits included with a Claude Max, Ultra, or Team plan and nobody adds funds, requests remain stopped until the next monthly credits arrive.